# Reference: the three settings of a `limited` environment

A cloud environment in Claude Managed Agents (beta) whose `networking.type` is `limited` offers three networking settings. Each is best understood by what it exposes to code running in the sandbox.

| Setting | Java | PHP | C# | Go |
| --- | --- | --- | --- | --- |
| `allowed_hosts` | `allowedHosts` | `allowedHosts` | `AllowedHosts` | `AllowedHosts` |
| `allow_package_managers` | `allowPackageManagers` | `allowPackageManagers` | `AllowPackageManagers` | `AllowPackageManagers` |
| `allow_mcp_servers` | `allowMcpServers` | `allowMCPServers` | `AllowMcpServers` | `AllowMCPServers` |

**`allowed_hosts`** makes every listed host reachable for any request, with Go's module services as the exception.

**`allow_package_managers`** opens the package manager hosts. That set is wide: it takes in all repositories and paths on `github.com`, `gitlab.com` and `bitbucket.org`, sites where anyone can publish and to which sandbox code can upload files. The recommended value is `false`. The exception is an environment whose `packages` setting names packages, since that configuration requires `true`. An agent that installs packages during a run is better served by adding just the registry hosts it needs to `allowed_hosts`.

**`allow_mcp_servers`** gives sandbox code no host at all, because Managed Agents makes MCP connections from Anthropic's servers. It is off unless you enable it, and off is the recommended state. Put the host of each MCP server that you run or trust in `allowed_hosts`, and keep in mind that doing so exposes that host to sandbox code too.

Neither `allow_package_managers` nor `allow_mcp_servers` adds any host for web search or web fetch.